# How to set up streaming and timeouts on an LLM gateway for Claude Desktop on 3P

Claude Desktop on 3P (third-party) needs responses to stream through the LLM gateway without buffering. Compaction of long conversations and Auto mode verdicts are both affected by this requirement. These steps cover the gateway and every hop between clients and the provider.

1. **Pass every event through as it arrives.** That includes the provider's SSE (server-sent events) `ping` events. Compaction uses a summary request that carries the whole conversation, and while the provider works on it, pings can be the only bytes on the connection. When a proxy buffers them, the session sees no bytes at all, and each attempt fails after about five minutes, or later if you raised `inferenceStreamIdleTimeoutSec`.

2. **Lengthen response timeouts along the whole route.** On every proxy and every load balancer, set the response timeout longer than your slowest complete response. A proxy whose timeout is shorter than the response takes will end the request with its own error, such as `504`.

3. **Raise `inferenceStreamIdleTimeoutSec` when the provider is slow to start.** Change this key if your provider needs longer before its first output on a large request.

4. **Test from a terminal.** Run a streaming `POST /v1/messages` request with `curl -N`, and aim it at the hostname that clients use. Watch how the output appears. Events should print as they are generated. If they all arrive in one burst at the end, the response is being buffered on the route, and step 1 needs another look.